**Passing one size check is not enough for Claude**

An image can have short sides and still be too expensive in tokens, or be cheap in tokens and still have one side that is too long. In either case Claude scales it down before processing, keeps the proportions intact, and goes no smaller than needed to satisfy both conditions. The first condition is the visual token budget, counted in 28×28 pixel patches. The second is the maximum edge length in pixels. In the Claude API's vision feature these are called the visual token limit and the edge limit.